**Q: Hi, I'm fairly new to this. The Claude API's beta endpoints gave me a 400 saying my credential is read-only. If I can't change it here, where does it get changed?**

It gets changed in claude.ai. The error code you received is `credential_read_only`, and the Claude API beta reference describes it this way: "The credential is read-only: it is changed in claude.ai." The status is HTTP 400, which many other beta error codes also use, so match on the code to recognize this case in a program.

Its details object is named `BetaCredentialReadOnlyErrorDetails` and contains an `error_code` field set to `"credential_read_only"`.